`client.Beta.Vaults.Credentials.Update` and `client.Beta.Sessions.Resources.Update` are two rotation methods in the Go SDK's beta API for Claude Managed Agents, and they target different credentials. The first rotates a credential stored in a vault. A vault holds the GitHub MCP credential, and a session references it through `VaultIDs`. The second replaces the `AuthorizationToken` set on an `OfGitHubRepository` resource, the token that belongs to a mounted repository. A session working with GitHub can involve both, each configured separately.

```go
// Repository token, rotated on the session resource
_, err = client.Beta.Sessions.Resources.Update(ctx, repoResourceID, anthropic.BetaSessionResourceUpdateParams{
    SessionID:          session.ID,
    AuthorizationToken: "ghp_your_new_github_token",
})
```